**Worked example: choosing endpoints to upload and reassign Zoom clips**

A developer using the partner-built Zoom plugin for Claude wants an integration that uploads clips and later changes who owns them. She opens `clips.md` in the plugin's rest-api skill, in the anthropics/knowledge-work-plugins repository on GitHub. The file mirrors Zoom's official API Hub OpenAPI document for Clips, and its endpoint methods and paths are generated from the `paths` object of that document.

Under the Upload tag she finds three operations:

```
POST /clips/files
POST /clips/files/multipart
POST /clips/files/multipart/upload_events
```

`POST /clips/files` uploads a clip file and carries the operation ID `UploadClipFile`. The other two concern multipart uploads. `POST /clips/files/multipart` (`UploadIqMultipartClipFile`) uploads clip multipart files, and `POST /clips/files/multipart/upload_events` both initiates and completes the multipart file upload for a clip.

For ownership she turns to the Transfer tag:

```
POST /clips/transfers
GET /clips/transfers/{taskId}
```

The POST operation, `Transferclipsowner`, transfers the owner of clips. The GET operation, `Transfertaskstatuscheck`, checks the status of a transfer task identified by `{taskId}`.

Her last step before implementation concerns scopes. The reference warns that scope names are set for each operation and are frequently granular, so she looks up every operation she plans to call on its Zoom API Hub operation page and records the exact scopes listed there.